An administrator connected a credential to a Claude Code access policy and later found plugins there that her change log never mentioned. The log copies plugin lists from the Compliance API feed (`GET /v1/compliance/activities`).

On `ccr_agent_proxy_profile_updated`, the activity for edits to a Claude Code agent proxy profile, `plugin_ids_incomplete` shows whether `plugin_ids_added` or `plugin_ids_removed` may omit changed plugins. The possible reasons are:

- A list was capped.
- A changed entry was not a plugin identifier.
- Plugins were added automatically when a credential was connected.
- What changed could not be determined.
- Both lists were left empty because the organization uses customer-managed encryption keys, or that is not known.

The flag is false when the update did not set the profile's plugins. Events recorded before these fields existed do not include it. Her log should store the flag beside the lists.